`compact_20260112` is the edit type that switches on compaction (beta server-side summarization of earlier context) in the Claude TypeScript SDK. It is written with an underscore and an unbroken date, and it sits inside `context_management.edits`. The same `client.beta.messages.create` call also needs a beta flag, whose spelling uses hyphens: `compact-2026-01-12`. Supported models are Fable / Mythos 5/5.1/5.2, Opus 4.6+ and Sonnet 4.6+.

```typescript
await client.beta.messages.create({
  betas: ["compact-2026-01-12"],
  model: "claude-opus-5-6",
  max_tokens: 16000,
  messages,
  context_management: {
    edits: [{ type: "compact_20260112" }],
  },
});
```